**Should the handoff narrate what the engineer on duty did, like "I restarted the worker and then I rolled back"?**

Not in that form. In the writing rules of the `oncall-handoff` report template (claude-tag-oncall plugin), the system and the customer are the subjects of sentences, and the oncall engineer is not. A sentence therefore starts from what the service did or what the customer experienced. The action can still be reported: the template's sample weekly digest line for checkout-api describes an incident as "SEV2, 42 min, ~2.7k failed checkouts, fixed by rollback", which records the rollback without making an engineer the subject.